Multilingual support is one reason to pick Claude for routing customer tickets. Claude can classify tickets in various languages without separate models and without extensive translation processes, which streamlines support for a global customer base. Under a traditional machine learning approach, each supported language typically requires either its own model or an extensive translation process. The contrast matters to teams that need to cover several languages and do not want to maintain a model for each.